A tool's definition can change after a user has first looked at it. Someone running servers on their own machine therefore needs a client that prompts again whenever such a change happens. That behavior complements a manual step, which is reading quickly through the descriptions of the tools that every installed server offers. Skimming tool descriptions and using a client that re-prompts together form one item of the personal checklist for local Model Context Protocol (MCP) server security.